A freelancer is prototyping a sales assistant on her laptop. It should recall client preferences between runs, and a plain folder is all the storage she wants. The Python and TypeScript SDKs for the Claude API ship a ready-made version of the memory tool for this case, `BetaLocalFilesystemMemoryTool`, which keeps Claude's memory files on the local filesystem.

In Python, she gives it a base path and passes it to the tool runner, the beta-namespace helper that drives the tool-use loop:

```python
import anthropic
from anthropic.tools import BetaLocalFilesystemMemoryTool

client = anthropic.Anthropic()
memory = BetaLocalFilesystemMemoryTool(base_path="./memory")

runner = client.beta.messages.tool_runner(
    model="claude-opus-5-6",
    max_tokens=1024,
    messages=[
        {
            "role": "user",
            "content": "Remember that customer Acme Corp prefers email follow-ups.",
        }
    ],
    tools=[memory],
)

final_message = runner.until_done()
print(final_message.content)
```

The call to `runner.until_done()` gives her the final message, with no handler code of her own.